`BaseToolExecutor` is held in `execution.py`, part of the `commerce_common` package in anthropics/commerce-agents. It covers dispatch, the failure ladder, skills, presentation, delegates and memory. The same module has `split_status`, which hands the `status` line of a call to the host. Delegates have their own module too: `delegation.py` holds `DelegateExtension`, an isolated model task placed behind a tool.